**The Claude API gave me a 400 over data retention for Claude Opus 5.6. Can I sidestep that by routing through a cloud platform?**

Changing platforms doesn't remove the rule. Claude Opus 5.6 requires 30-day data retention unless your organization is eligible to use it with zero data retention (ZDR), and the requirement also applies on cloud platforms, where you might need to turn retention on.

Amazon Bedrock has two details to check before you switch. Retention that your account already turned on for another model can also apply to Claude Opus 5.6, so look at what is currently enabled. There are also rules on who can use the model in AWS GovCloud (US), which you should read first if you work there.